While debugging a checkout form, a QA tester notices something odd. On the hosted staging site, Claude's screenshots and page reads leave out the card field, yet on the same form at `localhost` Claude sees it.

Both results are expected in the built-in browser of Claude Desktop on third-party (3P). The app keeps the password, one-time code, card, and Social Security number fields that it recognizes out of Claude's screenshots and page reads. This requires version 6.28899.2 or later in tasks and 18.35363.0 or later in Code sessions.

The protection has limits. In a Code session, Claude still sees these fields on a `localhost` page and in a local file, so the tester can debug the form there. It covers only fields that the app recognizes, and a script that Claude runs on a page can still read such a field.